Before any Model Context Protocol (MCP) feature can be added to the command-line chatbot in Claude Academy's course "Building with the Claude API", the Python application needs credentials, installed packages and a test run. The Anthropic API key goes into the project's `.env` file first. Dependencies come next, and either pip or UV can install them, with UV being the recommended choice. Launching the starter application to confirm that it all works is the last step. These three steps complete the setup of the starter project, `cli_project.zip`.